**Claude runs behind the scenes in our product on fixed instructions, and customers only see the output. How should I set up user profiles?** We may also offer zero data retention later.

**Answer:** Talk to your Anthropic account team before creating any. End users are the people outside your company who use your product or service, and when they cannot direct or prompt the model, that conversation comes first. User profiles are the records that let Anthropic separate one customer's requests from the rest of your traffic.

Raise the zero data retention (ZDR) plan at the same time. On certain models, offering ZDR in promptable offerings requires terms. The account team can say whether that applies to the models you offer and by what date to set up user profiles.